For capacity planning, the operations lead at a bus-tour company asks how long a silent booking conversation ties up a worker. Her developers give two answers, one minute and half an hour, and both are right.

In Claude Managed Agents (beta, Claude API and Claude Platform on AWS), a self-hosted worker's idle limit is how long it waits on an idle session before finishing with it. The starting value depends on how the worker is launched:

| Launch method | Default | Setting |
| --- | --- | --- |
| `ant` CLI worker | 60 seconds | `--max-idle` |
| SDK `EnvironmentWorker` | 60 seconds | `max_idle` (Python), `maxIdleMs` (TypeScript), `MaxIdle` (Go) |
| `cma-sandboxes` Helm chart | 30 minutes | `sandbox.idleTimeout` |

If she wants uniform behavior, each deployment needs its own setting changed. For Helm-started workers, that means the chart's `sandbox.idleTimeout`.